Fine-tuning Claude 3 Haiku in Amazon Bedrock, which trains a customized version of the model on a customer's data, can reduce costs and return results faster, according to Anthropic's July 10, 2024 announcement. The claim comes with a condition: it applies to production deployments where Claude 3 Haiku can be used in place of Sonnet or Opus.